**Anyone have a working Python snippet for adding an EFS end customer?**

Here is the call for Enterprise Frontier Safeguards (EFS, in beta) on Claude Models on Google Cloud (Google managed). It runs on a regular `anthropic.Anthropic()` client:

```python
client = anthropic.Anthropic()

profile = client.beta.user_profiles.create(
    name="Example Co",
    policy_attestations={
        "efs_edc_20261119": {
            "type": "list",
            "eligibility_list_id": "elst_...",
        },
    },
    workspace_id=workspace_id,
    betas=["platform-efs-attestation-2026-11-05"],
)
```

This both creates the customer's user profile and marks it as eligible. The `efs_edc_20261119` attestation has type `list` and points at the eligibility list you matched the customer against, so replace `elst_...` with that list's ID. Set `workspace_id` to your default workspace's ID, and keep the `platform-efs-attestation-2026-11-05` beta in `betas`.